`authorization_token` and `vault_ids` carry different GitHub credentials in a Claude Managed Agents (beta) session that creates pull requests. The `authorization_token` on the `github_repository` resource is the repo clone token, and it authenticates `git push` through Anthropic's git proxy. `vault_ids` attaches a vault holding the GitHub MCP OAuth credential, which authenticates MCP tools such as `create_pull_request`. The TypeScript call below sets both:

```ts
const session = await client.beta.sessions.create({
  agent: agent.id,
  environment_id: envId,
  vault_ids: [vaultId], // GitHub MCP OAuth credential
  resources: [
    {
      type: 'github_repository',
      url: 'https://github.com/owner/repo',
      authorization_token: process.env.GITHUB_TOKEN, // repo clone token
    },
  ],
});
```